**Q: I'm getting `-32001 Invalid access token` from Zoom MCP with a token I generated minutes ago. Could missing scopes cause that, even if it hasn't expired?**

They could. The `zoom-mcp` skill in the partner-built Zoom plugin for Claude gives three causes for `-32001 Invalid access token`: the token is expired, it is malformed, or it is missing required scopes. A fresh token can therefore still produce this error.

The listed fix is to refresh the OAuth token and verify the MCP-specific scopes. These are granular scopes such as `meeting:read:search` for `search_meetings` and `cloud_recording:read:content` for `get_recording_resource`, and the skill warns that they are not the same as Zoom's older broad REST scopes.